Opening the first question file of a late round, a topology student is surprised by its length and asks what it is meant to contain. It follows the Closing rule of `/math-proof:siege`, from the math-proof plugin, part of the escalation that begins at round ESC_ROUND. The judge writes one task file asking for a complete proof of exactly the missing statement, the one unproved step toward the goal, or an explicit counterexample to it. The file carries the statement verbatim from the summary. Every prior result it may rest on is spliced in full, with its proof, from the answer files using `cat` or `sed`, never paraphrased. It includes the chain's derivation of the [GOAL], so the worker sees what the statement is for and can say if that derivation is flawed. The judge's sketch comes as a suggestion the worker may discard.